A developer who wants to propose a correction or an addition to the documentation of Anthropic's Java SDK does so by opening an issue. That route is set out in the CONTRIBUTING.md file of the anthropics/anthropic-sdk-java repository. The pages in question live at platform.claude.com/docs/en/api/sdks/java, which is the home of the documentation for the Anthropic SDK for Java.